Cost optimization for agents built with Claude rests on four strategies. The first is using an appropriate model, starting with Claude Opus 5.6 for most workloads. The second is prompt caching, which reduces the cost of repeated context. The third is the Batch API for tasks that are not time-sensitive, although its discount doesn't apply to Claude Managed Agents sessions. The fourth is tracking token consumption to spot opportunities. High-volume agent applications can also contact Anthropic's enterprise sales team about custom pricing.